Code Review, the Claude feature that reviews GitHub pull requests for Team and Enterprise organizations, carries out every review in a managed environment on Anthropic infrastructure. All four stages run there: finding candidate issues, verifying them against the code, ranking them by severity, and posting the results. Reviews don't run in self-hosted environments.